**Quick check: the Dx Devextreme plugin has a dedicated skill for dxCheckBox, value states included. Correct?**

Correct. The skill is named devextreme-checkbox, and it ships in the Dx Devextreme plugin, which DevExpress makes for the Claude marketplace. Its job is to help developers use the DevExtreme CheckBox component, which is what dxCheckBox identifies. The topics it is meant for include CheckBox configuration and value states. A question about the value states of a dxCheckBox is within its scope whether you are working in Angular, React, Vue, jQuery or ASP.NET Core Controls.